A role comparison tool at an online travel agency labels a Claude Enterprise role "full access" whenever it finds an action containing the word "all". The label overstates what the role holds.

In the Admin API, `GET /v1/organizations/rbac_roles/{rbac_role_id}/permissions` can return two blanket grants for a custom role, each as a single row on an `organization` resource. `capability_access_all` covers every product feature, and `capability_access_all_ga` covers those not labeled beta or research preview. Neither variant includes:

- model access
- the admin-panel permissions whose names start with `permission_`
- `inference_hooks_inspection`

The last of these is held only through a row that names it, so the tool must find that row before reporting it. The developer should mark product features from the blanket row and avoid inferring any of the three excluded items from it.